# The Life of a Screen Share in the Zoom Video SDK for Web, in Order

This timeline follows one share between a sender's app and a viewer's app, using the calls shown in the partner-built Zoom plugin in Anthropic's knowledge-work-plugins repository. On both sides, `stream` is the media stream from `client.getMediaStream()`.

**1. The sender starts.** The sender's app calls `startShareScreen`. In the plugin's example, an error with `type` equal to `'INVALID_OPERATION'` and `'extension'` in its `reason` means that a legacy browser needs a Chrome extension, and `error.extensionUrl` holds the link to install it.

**2. The viewer renders.** When `active-share-change` reports `'Active'`, an app on the legacy canvas-based method calls `await stream.startShareView(receiveCanvas, userId)`. An app on the recommended VideoPlayer-based method (SDK 2.2.10 and later) calls `attachShareView(userId)` instead.

**3. Conditions change during the share.** A window switch is one example of what raises `share-content-change`, which carries `payload.userId`. A change of size raises `share-content-dimension-change`, whose `payload.width` and `payload.height` help with resizing the container. A change of privilege raises `share-privilege-change` with `payload.privilege`.

**4. The sender pauses.** `await stream.pauseShareScreen()` pauses the outgoing share, and `await stream.resumeShareScreen()` resumes it.

**5. The sender stops.** `await stream.stopShareScreen()` ends the share.

**6. The viewer cleans up.** On `'Inactive'`, the canvas-based app calls `await stream.stopShareView()`. The VideoPlayer-based app calls `detachShareView`, which may return one element or an array, so the plugin's example removes elements in both cases:

```javascript
const elements = await stream.detachShareView(userId);
if (Array.isArray(elements)) {
  elements.forEach(e => e.remove());
} else if (elements) {
  elements.remove();
}
```